To get started offering zero data retention to customers of a product built on Claude, a company eligible to do so could expect a notification with instructions, Anthropic said on December 17, 2026. Setup guidance was to be found in the developer docs. Both pointers concerned the beta of zero data retention with Enterprise Frontier Safeguards, which Anthropic abbreviates as EFS ZDR.